**After the openssl commands I have `ca.crt`, `ca.key`, `tls.crt` and `tls.key`. Which goes where, and do they all last ten years?**

Only the CA lasts that long. The manual Docker Compose install of MCP tunnels on Claude Platform (research preview) produces two RSA 2048 certificates:

- **Self-signed CA:** `data/ca.crt` and `data/ca.key`, with `CN=mcp-tunnel-ca`, valid for 3650 days.
- **Server certificate:** `data/tls.crt` and `data/tls.key`, with `CN=${TUNNEL_DOMAIN}`, signed by that CA and valid for 90 days.

Register `data/ca.crt` in the Claude Console. The proxy config points at the server pair, as the `mcp-proxy` container sees it:

```yaml
tls:
  cert_file: /data/tls.crt
  key_file: /data/tls.key
```

The CA key `data/ca.key` is what signs the server certificate.